`result.type` and `result.error.type` are both open sets in Claude Managed Agents (beta), so a handler for a dynamic workflow's `workflow_run.status_ended` needs two fallbacks. Branch on `result.type` first, and read an unfamiliar value as a run that ended some other way. Within `"error"`, an unfamiliar `result.error.type` is a generic failure. `result.error.message` is safe to log: the server writes this short sentence, and it holds no run content. In Python, on a parsed event:

```python
result = event["result"]
if result["type"] == "error":
    print(result["error"]["type"], result["error"]["message"])
elif result["type"] not in ("completed", "stopped"):
    print("run ended some other way")
```